**Q: I don't trust the estimates on the Claude Code Value tab. It's a black box with fixed assumptions, isn't it?**

No on both counts. The Value tab of Claude Code analytics, which reports estimated productivity lift, cost per commit and estimated annual value, shows every formula it uses inline, so you can read how the numbers are calculated. The assumptions are also editable. Click any input, change it to match what your organization believes is accurate, and the estimates recalculate. If you're an Owner or Primary Owner on a Team or Enterprise plan, go to **Analytics > Claude Code** (claude.ai/analytics/claude-code), select the "Value" tab, and review the inputs before you share the figures.